Token counts on a machine-learning experiment manager stay higher than its developer expected. Old dataset previews disappear from the prompt as planned, yet verbose output from training runs that finished hours ago remains.

The training runs are async tools: the app answers each tool call with `status: "running"` while the job continues. Tool result clearing, the `clear_tool_uses_20250919` strategy of context editing on the Claude API, treats those calls as exempt. It never clears a call answered with `status: "running"`, and it never clears any of that call's results, even after the call has ended. The call's tokens stay in the prompt.

No amount of waiting makes the strategy remove that training output, so the developer can budget for it and have the tool return a brief metrics summary in place of full logs. Context editing is in beta and uses the `context-management-2025-06-27` header.